A game studio's code-review tool runs on Claude Sonnet 4.5 through Amazon Bedrock. Its developer chops a 600,000-token engine codebase into slices, reviews each slice separately, and misses bugs that span files.

The slicing follows from the model's context window, the number of tokens it can work with in one request. On the `bedrock-runtime` endpoint there are two sizes:

- **200k tokens:** Claude Haiku 4.5, Claude Sonnet 4.5, Claude Opus 4.1 and Claude Opus 4.5
- **1M tokens:** Claude 4.6 and later models

Moving to a 4.6 or later model, such as Claude Opus 4.6 (`global.anthropic.claude-opus-4-6-v1`), gives a window large enough for the whole codebase. Staying on any of the four 200k models means the slices remain necessary.

A second ceiling is independent of tokens: Bedrock limits each request payload to 20 MB.